**Substance over label in a protected demand letter**

A demand letter meant to be a protected settlement communication gets two things in its draft: the settlement-communication marker, and content built as a discussion of compromise so that more than the label backs the posture. The stated reasoning is that conduct and context give rise to the protection and labeling alone does not, which makes the marker a belt-and-suspenders measure. That view is set out in the settlement-communication posture question of `/demand-intake`, a skill in Anthropic's claude-for-legal repository.